**Q: I'm new to this. A teammate set up trace export for our organization, and I'd like to know whether the spans include the actual messages or just metadata. Where does that show up?**

Find the `platform_telemetry_destination_created` activity in the Claude Compliance API feed (`GET /v1/compliance/activities`) and open its optional `traces` object, which holds the destination's settings for traces at registration:

- `enabled` says whether the destination receives traces.
- `content_mode` is `"metadata_only"`, or `"content"` when exported spans also carry message and tool content.
- `max_content_bytes` is the most bytes of content that one exported span keeps. It is omitted when the destination sets no bound, in which case only Anthropic's maximum applies.

```json
{
  "traces": {
    "enabled": true,
    "content_mode": "metadata_only"
  }
}
```

Later content mode changes appear in `platform_telemetry_destination_updated` activities.